Rules and volumes that name a repository's old folder stop applying on the Claude Code 2.1.329 self-hosted runner if that repository has unusual characters in its address path, because it is cloned again into a new folder while the old clone is left in place. Another layout change concerns two host names sharing one owner/name: existing clones do not move, and the second host's clone goes in the base folder under `_repos/clones/<host>/`.